# Worked Example: Enabling a Federation Rule for One Workspace with Terraform

The Anthropic Terraform provider, installed from the source address `anthropics/anthropic`, manages an Anthropic organization and Claude Managed Agents resources as code. It is in public beta, and Anthropic warns that breaking changes may require updates to a configuration. Its `anthropic_federation_rule_workspace` resource enables a federation rule for a specific workspace.

The documented example declares the resource as follows:

```terraform
resource "anthropic_federation_rule_workspace" "example_federation_rule_workspace" {
  federation_rule_id = anthropic_federation_rule.example_federation_rule.id
  workspace_id       = "wrkspc_01AbCdEfGhJkLmNpQrStUvWx"
}
```

The first line inside the block sets `federation_rule_id`, the ID of the federation rule. Rather than a literal value, it uses a reference to the `id` of another resource, `anthropic_federation_rule.example_federation_rule`. The second line sets `workspace_id`, the tagged ID of the workspace to enable the rule for. Here the value is a string literal, a placeholder ID that carries the `wrkspc_` prefix.

Both arguments are required, and both are Strings. Neither can be updated in place. If the `workspace_id` in this block is later edited to name a different workspace, Terraform replaces the resource, which means that it destroys the existing one and re-creates it. An edit that changes the value of `federation_rule_id` has the same effect.

The resource also has a read-only `id` attribute. Its value is the tagged ID of the workspace that the rule is enabled for, not the ID of the federation rule.